November is close, and the person who handles operations at a neighborhood arts center has been handed the holiday fundraising appeal on top of payroll and building repairs. The center employs nobody for marketing. He can spare perhaps a few hours each week.

Claude Academy offers an example that matches these limits, "Plan a year-end campaign with Claude". It shows an operations lead at an organization with no marketing staff who has a year-end campaign to plan, and it frames the job as a year-end campaign on five hours a week. Because the example assumes neither a marketing team nor much time, he can compare it directly with his own schedule. He finds it by opening the Claude for nonprofits collection on Claude Academy and looking under "See Claude for Nonprofits in action".